**Troubleshooting: surprises when running `drop_block_probe.py`**

`drop_block_probe.py` is a Python script that replays captured requests to test preserved thinking, the Claude API check that invalidates a `thinking` block when the conversation before it was edited (Claude Fable 5.2 and Claude Haiku 5.5 are among the models that apply it). It always sends the `thinking-binding-controls-2026-08-01` beta value and cannot replay Amazon Bedrock or Google Cloud Vertex AI captures.

**The probe warns about a credential in my capture.**
It does this whenever a capture carries one. From each capture it uses the request body and the `anthropic-beta` header and nothing else, so a recorded `x-api-key` or `Authorization` header serves no purpose and should not have been saved.

**The error in my `--json` file is shorter than the one I saw on screen.**
This is intended. API validation messages can echo values from the request, so an error that did not come from the conversation check is saved as only its type and field path. Read the terminal for the complete text.

**The saved 400 is worded differently from the server's response.**
For the conversation check's own 400s, the report stores a reconstruction assembled from the block path, the fixed clause and the first-changed-message diagnostic. It never copies the server line. The terminal again shows the original.

**I can't find the conversation text in the report.**
None is there. The file is limited to request ids, statuses, entries, headers, digests, token counts and file names.

**May I send the report to a colleague?**
Yes, on one condition: search it first for any piece of your API key or token.